**Five messages that let Claude report a slow test's outcome**

By the time a slow test run ends, an async tool loop on the Claude API has accumulated five messages over three requests: the task, the `run_tests` call, its running result, the `wait` call, and the closing results. All five go to `client.messages.create` in the Python SDK, and the outcome for `toolu_01` omits `status`.

```python
import anthropic

run_tests = {
    "name": "run_tests",
    "description": "Run the test suite of one package. A run takes minutes.",
    "input_schema": {
        "type": "object",
        "properties": {"package": {"type": "string"}},
        "required": ["package"],
    },
}

history = [
    {"role": "user", "content": "Run the tests of the api package and tell me what failed."},
    {"role": "assistant", "content": [
        {"type": "tool_use", "id": "toolu_01", "name": "run_tests", "input": {"package": "api"}}]},
    {"role": "user", "content": [
        {"type": "tool_result", "tool_use_id": "toolu_01",
         "content": "Started job 12. The tests are still running.", "status": "running"}]},
    {"role": "assistant", "content": [
        {"type": "text", "text": "The tests are running."},
        {"type": "tool_use", "id": "toolu_02", "name": "wait", "input": {}}]},
    {"role": "user", "content": [
        {"type": "tool_result", "tool_use_id": "toolu_02", "content": "A result arrived."},
        {"type": "tool_result", "tool_use_id": "toolu_01",
         "content": "227 passed, 1 failed: test_login"}]},
]

client = anthropic.Anthropic()
response = client.messages.create(
    model="claude-opus-5-6",
    max_tokens=1024,
    tools=[run_tests, {"type": "wait_20261101", "name": "wait"}],
    messages=history,
)
```